Tags on local sessions let users in eligible Claude Enterprise organizations label Claude Code or Cowork work done on their machines, for instance with a cost code. A session inside a claude.ai project can't be tagged this way. The Claude Compliance API exposes the labels on all three local session endpoints (list, retrieve, and messages) in a `tags` object that uses the same format as a chat's `tags` object:

```json
"tags": {
  "cost_code": "CC-4410"
}
```